**New to this. What do I install, and where does my key go, for the Cookbook's scheduled reviewer?**

The Claude Cookbook recipe "Build a scheduled repository reviewer" needs Python 3.11 or later and three setup steps. First, install the Claude Agent SDK and the dotenv loader:

```
pip install -U "claude-agent-sdk>=0.2.140" python-dotenv
```

Next, put your Anthropic API key in a `.env` file:

```
ANTHROPIC_API_KEY=your_key_here
```

Finally, load the environment variables in Python:

```python
from dotenv import load_dotenv
_ = load_dotenv()
```

Run the notebook from its own directory so that the files it writes land beside it.